**How the actor clause differs across the Security posture attestation rules**

One activity type, `org_security_control_attestation_updated`, feeds all five of Anthropic's sample attestation rules for Security posture. They run in a security information and event management (SIEM) system over activities stored from the Compliance API Activity Feed. Their treatment of the actor is a useful way to tell them apart.

| Rule | Actor condition |
|---|---|
| A risk was accepted | not a `system_actor` |
| A control was attested as Failed | not a `system_actor` |
| Editor outside an allowlist | neither a `system_actor` nor a listed `user_actor` |
| Many changes by one person | `user_actor` only |
| Attestation ended automatically | none |

The Failed rule shows the simple exclusion:

```sql
type == "org_security_control_attestation_updated"
AND status == "control_failed"
AND actor.type != "system_actor"
```

It exists so that someone follows up on the control. An automatic change, such as a lapse, keeps the `status` while attesting nothing new, so it is excluded.

The allowlist rule adds a second exemption, `NOT (actor.type == "user_actor" AND actor.user_id IN allowed_user_ids)`, and has no `status` condition. It fires when an attestation is recorded, changed, saved again, or cleared. Because it names only what is exempt, any other actor type triggers it, not just unlisted people.

That rule can be exercised directly. A person who can attest but is missing from the list attests to a control that has no attestation and whose result no one relies on, then clears it. The attestation can alter that control's result until it is cleared, and the two activities may take a while to reach the Activity Feed.